**Q: To make my Claude agent faster, should I set the timeout and `max_tokens` as tight as possible?**

No. A timeout, a turn cap (a limit on model calls per task) and `max_tokens` are stops: limits enforced from outside the model, by your code or by the Claude API. Their job is to catch runaway tasks, such as a stalled call or a loop that keeps looking things up. Set each one above what your healthy tasks need, because a stop that fires cuts the task off with no answer. With thinking on, `max_tokens` also covers thinking and tool calls, so a low cap can end a request before any answer is written.

Decide in advance what the user sees when a stop fires, such as a partial answer, a retry, or a handoff.